**Q: We sell a pretty specific product, and I'd hate to get a generic plan. Will the Common Room plugin's account plan reflect what my company actually sells?**

A: It is designed to, on one condition: your company context has to be available. During the synthesis step, where all the gathered data is combined into a structured plan, the `generate-account-plan` command points Claude to `references/my-company-context.md`. When that context exists, Claude is told to tailor three parts of the plan to your product and your ICP (ideal customer profile): the executive summary, the opportunities and the action items. The tailoring instruction names those three parts specifically and applies only when the company context is there to use.